A platform lead at a logistics company has Claude investigating alerts in her team's incident channel, working from playbooks drafted from past incidents. She wants to know when to check whether those playbooks still give good answers.

Anthropic's On-Call Kit (GitHub repository anthropics/oncall-kit, a reference implementation that is not maintained) covers this in `eval/replay.md`. The file defines a replay evaluation: resolved incidents are run through the playbooks again and the resulting diagnoses are graded. It names four moments to use it. The first is Phase 3 of setup, the gate that asks whether the mined playbooks work. The second is daily during the shadow period, when diagnoses post to a review channel while humans respond as normal. The third is after any substantial playbook change, and the fourth is after major infrastructure changes. A slow calendar cadence, quarterly, backstops all four.